`ugc-creator-brief` prepares a clear production brief for a creator of user-generated content (UGC). It is part of UGC Video Ads Skills - Automations.app, a plugin in the Claude marketplace. The listing says that the brief includes deliverables, proof, talking points, filming instructions, review and usage rights. The skill does not contact or book creators.